`anthropic-version` is a header that every Admin API user-management request for Claude Enterprise has to carry. Who adds it depends on the client. A cURL request sets it by hand, alongside the key in `x-api-key`. The SDK and the `ant` CLI attach both the version header and the key themselves once the `ANTHROPIC_API_KEY` environment variable holds the Admin API key, which is why this Python example sets neither:

```python
client = anthropic.Anthropic()

users = client.organization.users.list(limit=20)
```